The `bedrock-runtime` endpoint in the project's Region is where a platform sends every Enterprise Frontier Safeguards (EFS) request on Amazon Bedrock. Each request names two things: the end customer's Bedrock project and the user profile linked to it, which identifies that customer to Anthropic. The two IDs fail differently. A missing or different user profile produces a 400 error. A request that leaves out the project can be served without EFS, and no error is returned.